**Limiting file downloads in SSH remote sessions**

With an SSH remote session in Claude Desktop on third-party (3P), users work on code that lives on a development server, build box or cloud workstation without copying it to their device, because the Claude Code engine runs on that machine. The feature begins with Claude Desktop 1.40609.0 and is off until hosts are allowed with `sshHostAllowlist`. An administrator who wants to restrict file downloads for these sessions does so with `remoteFileDownloads`.